# Loud and Quiet Changes on the Claude API, June 2026

When a platform withdraws a capability, an affected request either fails or succeeds with different behavior. Four Claude API changes from June 2026 show both outcomes.

**Retired models failed.** On June 15, 2026, Claude Sonnet 4 (`claude-sonnet-4-20250514`) and Claude Opus 4 (`claude-opus-4-20250514`) were retired, and every Claude API request to them began returning an error. Anthropic recommended Claude Sonnet 4.6 in place of the first and Claude Opus 4.8 in place of the second. Researchers could request ongoing access through the External Researcher Access Program.

**Some parameters failed on Claude Sonnet 5.** At its June 30, 2026 launch, `claude-sonnet-5` returned a 400 error for manual extended thinking (`thinking: {type: "enabled", budget_tokens: N}`), which had been deprecated on Claude Sonnet 4.6 and was now removed. It also returned a 400 error for non-default values of the sampling parameters `temperature`, `top_p` and `top_k`. A third change concerned a default: adaptive thinking became on by default.

**Fast mode went both ways.** Fast mode is requested with `speed: "fast"`. Two Opus models lost it with opposite results:

| Model | Event | Result of `speed: "fast"` |
|---|---|---|
| `claude-opus-4-7` | Deprecated June 25, 2026, with removal set for July 24, 2026 | An error after removal |
| `claude-opus-4-6` | Removed June 29, 2026 | No error; standard speed, standard rates |

Error monitoring could not detect the Claude Opus 4.6 case, because those requests kept succeeding without fast speed or premium pricing. The response's `usage.speed` field reported the speed that was used, so that field showed the change. For both models, keeping fast mode meant migrating to Claude Opus 4.8.